**`POST /crm/v3/objects/{type}/search`**

`POST /crm/v3/objects/{type}/search` is the HubSpot CRM search endpoint. Every field of its body is optional; `limit` can be at most 200, and `sorts` takes one `{propertyName, direction}` entry. The hubspot-api skill reference in Anthropic's claude-tag-plugins repository also notes three constraints that the skill's `SKILL.md` explains: the 5/6/18 filter caps, a ceiling of 10,000 results, and an eventual-consistency caveat.

```
POST /crm/v3/objects/{type}/search
{filterGroups?, sorts?, query?, properties?, limit?, after?}
```